**One model, a different ID on each upstream**

Claude Opus 4.8 can be a provisioned-throughput ARN on one Amazon Bedrock upstream, `us.anthropic.claude-opus-4-8` on another, and `claude-opus-4-8` on the Anthropic API. The Claude apps gateway picks the right identifier by looking up the `name:` of the upstream it's calling. You record those pairs in `gateway.yaml` under the model's entry in `models:`, in the `upstream_model:` map.

```yaml
models:
  - id: claude-opus-4-8
    label: Claude Opus 4.8
    upstream_model:
      bedrock-pt: arn:aws:bedrock:us-east-1:111111111111:provisioned-model/abcdef
      bedrock-od: us.anthropic.claude-opus-4-8
      anthropic-fallback: claude-opus-4-8
```